A founder's prototype gets most tasks right, and colleagues say that is good enough to ship. Chase Adams, VP of AI Engineering at Rocket Money, explained to Anthropic why he parts ways with that attitude. Across the industry, he said, people call it great if an agent gets 70% of the way there. For a focused product where people care about it being right, there is a lot more complexity in keeping it from going off the rails, and "A generic harness hides that complexity." That is why Rocket Money built Rowan, its Claude-based financial assistant, the way it did. Adams also holds what he calls a counterintuitive belief: "by the time agents are good enough to be good enough, they won't need most of what we are doing now."